**Q: In Python, how do I make sure a timeout on Claude's bash tool also takes out child processes?**

Kill the process group. Here `session` is your wrapper object for the Claude API's bash tool (`bash_20250124`): `process` is the long-lived bash process, started with `start_new_session=True` so it has its own group, `execute_command` runs a command, and `restart` replaces the shell.

```python
import concurrent.futures
import os
import signal


def execute_with_timeout(session, command, timeout=30):
    with concurrent.futures.ThreadPoolExecutor(max_workers=1) as pool:
        future = pool.submit(session.execute_command, command)
        try:
            return future.result(timeout=timeout)
        except concurrent.futures.TimeoutError:
            os.killpg(session.process.pid, signal.SIGKILL)
            session.restart()
            return f"Error: command did not finish within {timeout} seconds"
```

A single worker thread runs the command while `future.result` waits, 30 seconds by default. On timeout, `os.killpg` ends the shell plus every process the command started. Send the returned message to Claude as a `tool_result` with `is_error` set to `true`.